Testing the Anthropic SDK for Java usually requires no setup, even though most of its tests depend on a mock server. That server is generated from the OpenAPI spec, whose URL comes from the file `.stats.yml`, which spares the contributor from supplying a path. Starting the server and shutting it down at the end are both handled by the test script of the anthropics/anthropic-sdk-java repository:

```sh
$ ./scripts/test
```